**New to this. When would I ever have to think about "sign-in connections" after adding Claude login?**

A sign-in connection is the record of a lasting link between your app and a user's Claude account. It becomes your concern in four situations:

- You store refresh tokens for your users.
- A refresh that used to succeed now returns an error.
- You need to cut off your app's access for one user, for example after a token leaks.
- A user asks whether your app is linked to their Claude account.

An app that needs a user's details only at the moment of sign-in follows the ordinary flow for signing users in with Claude. The whole feature is a Beta Service and might not be suitable for production use.